**What a reviewer can learn from a held `pip install`**

Before approving `pip install -r requirements.txt` in a Claude Managed Agents (beta) session, a reviewer can read the tool, its input, the outcome and the policy from a single event:

```json
{"type": "agent.tool_use", "id": "sevt_01def...", "name": "bash", "input": {"command": "pip install -r requirements.txt"}, "evaluated_permission": "ask", "evaluation": {"type": "always_ask"}, "processed_at": "2026-03-25T14:01:45Z"}
```

The outcome `"ask"` means the command is waiting, and `always_ask` is the reason. Copy the `id` into `tool_use_id` on a `user.tool_confirmation` to answer this `agent.tool_use` event.